**Decision Guide: Where to Start With Claude's Plans**

Anthropic's claude.com homepage lists six pricing plans for Claude, its AI assistant: Free, Pro, Max, Ultra, Team, and Enterprise. Three questions help a newcomer read that lineup.

**Do you want to begin without paying?**
If so, the Free plan is the relevant option. It requires no payment, and in exchange it offers limited use. Someone who only wants to try Claude can start there, knowing that use on this plan is limited.

**Are you working alone or with other people?**
Claude can be used for one's own personal purposes. When the goal is to collaborate with teammates, Anthropic points to creating a Team account. Team is also the name of one of the six plans.

**Are you setting a budget from a listed price?**
Two cautions apply to the prices shown on claude.com. First, those figures do not include applicable tax, so where tax applies it comes on top of the number displayed. Second, both prices and the plans themselves are subject to change at Anthropic's discretion. A budget built on a displayed price should leave room for tax and be rechecked, and the set of six plan names should not be treated as permanent.

In short form: no payment points to Free, with its limited use; collaboration with teammates points to a Team account; and every displayed price is a pre-tax figure that Anthropic may change.